**Whose job is it to map Claude's points onto the real screen?**

Yours, as the author of the desktop driver. Whenever the images you send differ in size from the display, your code translates Claude's points into display pixels and translates the reported cursor location into screenshot pixels. Neither the Python nor the TypeScript SDK does any of this for the beta class `BetaAbstractComputerToolset20260801`. The fields affected are `coordinate`, `start_coordinate` and the two corners of the `region` given to `zoom`, all delivered exactly as sent.